# The desk_agent eval: what it is and what it contains

The `desk_agent` package, at `latency_optimization/desk_agent` in the anthropics/claude-cookbooks GitHub repository, is the eval behind the latency cookbook. It models a desk assistant for auto claims at Acme Insurance, a made-up insurer. Every person, shop, claim and policy in the data is invented, and any likeness to a real one is a coincidence.

The setup is the same each time. An adjuster gives the assistant one task about one claim. The assistant works from a long policy manual in its system prompt, looks up what it needs with tools, and ends by calling the task's recorder tool, which records its answer.

That manual comes from the cost optimization cookbook, extended with three parts: a settlement procedure in Section 9, a parts catalogue in Appendix A, and the assistant's three tasks in Section 10. Letter templates and catalogue rows stay out of the prompt, because the assistant reaches them through the `get_template` and `lookup_parts` tools.

There are 154 tasks in `data/final/`: 50 letters, 54 quotes and 50 pre-screens. They were generated once from a fixed seed, which `meta.json` records, and loading them never generates anything. Each answer key was computed by a solver that applies the manual's rules, so every key follows from the manual and the task's own material.

The package ships the tasks, the system prompt, the simulated tools and the graders. It depends on the standard library only and calls no API, so any agent loop can drive it. Its `_gen/` folder holds the manual's text, the parts catalogue and a grader for each task type, and the package reads `items.json` and `ledgers.json` from `data/final/`. The generators and solvers are not included.